# Code review: an icon loader for an MCP client

A client for the Model Context Protocol (MCP, specification 2026-07-28) displays the images that servers list in the `icons` property of their tools. The proposed loader, in pseudocode, reads each icon's `src` URI:

```text
for each icon in icons:
    download icon.src with the session's cookies and Authorization header
    follow every redirect
    read the whole body into memory
    insert the image into the page as received
```

**Overall.** The loader trusts the server's data. Consumers of icon metadata MUST take security precautions, which means handling both the metadata and the downloaded bytes as untrusted input and guarding against network, privacy and parsing risks.

**No scheme check on `icon.src`.** Only HTTPS and `data:` URIs are acceptable. Clients MUST reject unsafe schemes such as `javascript:`, `file:`, `ftp:`, `ws:` and local app URI schemes.

**Cookies and `Authorization` header.** Remove them. Icons have to be fetched with no cookies, no `Authorization` header and no client credentials. Also add a check that the icon URI shares the server's origin, which lowers the risk of exposing data or tracking information to third parties.

**"Follow every redirect."** A redirect must not change the scheme or lead to a host on a different origin. Refuse both.

**"Read the whole body."** An oversized file, huge dimensions or a GIF with excessive frames could exhaust the client's resources, and the loader must withstand that. Consumers MAY set limits on image and content size, so a cap here is permitted.

**"Insert as received."** An icon payload MAY hold executable content, for instance an SVG with embedded JavaScript or extended capabilities. Fetching and rendering both call for caution. The client MAY sanitize files before rendering or refuse particular file types.